**Q: After interrupting a session I waited for `workflow_run.status_idle` to confirm the workflow paused. It never came. Is the event unreliable?**

**A:** Whether you get it depends on what caused the pause. For a workflow run in Claude Managed Agents (beta), a pause at the session's budget sends `workflow_run.status_idle`, but a pause after an interrupt might send nothing, so don't block on it in that case. When the event does arrive, it tells you only that the run paused. It doesn't state the cause, and the budget is one example of a cause. An idle run remains open until `workflow_run.status_ended`.